`Content-Type` on a Compliance API file download reports the MIME type recorded for the stored content of a Claude Enterprise file. When claude.ai stored a document as extracted text, that header can still name the original document format, and so can the file name and the `mime_type` field. Determine the format from the returned bytes instead. The `size_bytes` and `md5` fields refer to the stored content, not to the file the user uploaded.